An open-source maintainer keeps her project's instructions in `AGENTS.md` and has no `CLAUDE.md`. She asks whether Claude Code will read her file, and what happens if a contributor adds the other one.

The built-in `agents-md` mod, a plugin shipped inside Claude Code, settles this through one option with four values:

- `claude-md-or-agents-md`, the default, loads `AGENTS.md` where the project has no `CLAUDE.md` of its own.
- `claude-md-and-agents-md` loads it beside `CLAUDE.md`.
- `managed-only` drops the project's and the person's instruction files and keeps the organization's.
- `claude-md` uses `CLAUDE.md` alone, as the engine reads it.

Under the default her file is loaded today, placed and framed exactly as the engine places `CLAUDE.md`, with nested ones loaded on a `Read`. If the project gains a `CLAUDE.md` and she wants both files, `claude-md-and-agents-md` is the value to choose.